**Worked example: checking the computer toolset without a model**

A developer has a VNC server running and wants to test the example driver from Anthropic's Computer Toolset Quickstart (anthropics/claude-quickstarts) before involving Claude. The driver is the code that performs desktop actions on that server. The Python side requires Python 3.10+ and `anthropic` 2.0 or later, which provides `anthropic.tools.computer`; the TypeScript side requires Node.js 20+ and `@anthropic-ai/sdk` 1.0 or later, with `@anthropic-ai/sdk/helpers/beta/toolsets`. Running a task with the model needs `ANTHROPIC_API_KEY`, but this check does not.

```bash
python exercise.py        # Python
npm run exercise          # TypeScript
```

The script sends model-style calls through the tool runner's own entry point and prints every `tool_result` as the model would see it, minus the screenshot bytes.

Six calls should be answered: `screenshot`, a `left_click` at the centre of the screen, `type`, `key`, `wait`, and a second `screenshot`, retried for a few seconds if the server lags. All five tool names are among the ten the driver implements; the remaining five are `right_click`, `double_click`, `triple_click`, `mouse_move` and `scroll`. Of these tools, `key` understands a name like `Page_Up`, one character, or a chord like `ctrl+s`, although `shift+a` yields only `a`. Clicks given no coordinate act at the pointer's last position, and they hold any modifier chord found in their `text`.

Two calls should come back with `is_error`. One is a `left_click` a single pixel off the screen. The other is `zoom`, which the driver omits along with `left_click_drag`, `left_mouse_down`, `left_mouse_up`, `middle_click`, `hold_key` and `cursor_position`. Refusing unimplemented tools is the SDK's job, as are the tool schemas and the tool runner.

If any call returns differently, the script exits non-zero.